To give Claude access to legal data such as legislation, case law and regulatory guidance, one option in the Claude marketplace is a plugin that links Claude to a Model Context Protocol (MCP) server. The listing calls this server fast and developer-friendly. The server is the Lawstronaut MCP, and the plugin that makes the connection is named Lawstronaut.